**My script builds a file in memory. Do I have to save it to disk before uploading it with Anthropic's Python client?**

Saving it first isn't necessary. File upload parameters in the Anthropic Python SDK accept several forms: a `PathLike` object such as `pathlib.Path`, a tuple of `(filename, content, content_type)`, or a `BinaryIO` file-like object. The tuple suits your case, since you can hand over the bytes directly:

```python
from pathlib import Path
from anthropic import Anthropic

client = Anthropic()

# From bytes in memory
client.files.upload(
    file=("file.txt", b"my bytes", "text/plain"),
)

# From a file on disk
client.files.upload(
    file=Path("/path/to/file"),
)
```

Both calls use the same `client.files.upload()` method and the same `file` parameter; only the form of the value changes.